Halfway through a negotiation, an event planner named Yuki hears her client add a second day to the conference. The deal in her CRM still carries the value of a one-day booking.

The amount check in `crm-autopilot`, a skill in Anthropic's small-business plugin, asks whether the latest email or meeting mentioned a different deal size. Three kinds of evidence qualify: explicit revised pricing in a pricing email, expanded scope in a meeting, or reduced scope the customer accepted. Yuki's added day is expanded scope.

What follows depends on her CRM. For HubSpot's `amount` field, the skill tells Claude to propose an updated amount, shown as current → proposed, and to write it only with her approval. On Salesforce, the `Amount` field is flag only and never written, so Claude would raise the discrepancy and leave the value unchanged.